# Handoff note: release pipeline setup is paused on a scan error

**State of the work.** I am setting up a release pipeline for an organization-owned plugin in a `manual` marketplace, using the Claude Platform Plugins API. The version we want served has a content scan with `status` `errored` and `reason` `scan_invalid_archive`. The plugin is not pinned yet, so any upload could make members lose it.

**Why I did not rescan.** This reason means the archive was refused or could not be processed, and the content of the files was never checked. Another scan would not help; the archive needs fixing. Had the reason been `scan_did_not_finish`, meaning the scan did not complete or its result is no longer available, a new scan would have been the right step.

**Options, in the order they must be tried.**

1. *Use another stored version with the content we want.* I found none.
2. *Finish setup with the version members are served now.* This requires an unpinned plugin whose served version is not withheld by its scan. Both conditions hold, so this is our path.
3. *Upload a new version during setup.* This is the fallback for every other case, and we do not need it.

**Your next steps.** Complete setup with the served version. Repair the archive, then upload it through the pipeline's steps for a new build.

**Where to stop.** Contact support and upload nothing further in these cases:

- A new scan of unchanged files ends `errored` with the same `reason`.
- You store a new version after an `unknown` result, it reads `unknown` too, and the files need no change.
- You end up on option 3, the new version gets the same result, and there is nothing more to change.